Idris added `cache_control` to the last of his three small tools, saw no error, and saw no change in cost either. His agent, which schedules music lessons, runs on Claude Sonnet 5 through the Messages API.

Prompt caching stores the prefix of a request, up to the marked cache point, but it has a minimum size. On Claude Sonnet 5, a cached prefix has to be at least 1,024 tokens. When it's shorter, nothing is cached and no error says so. Three brief tool definitions may fall under that line, and `cache_creation_input_tokens` and `cache_read_input_tokens` are the counts to check.

Once a prefix qualifies, the Claude Sonnet 5 prices apply: writing it costs 1.25 times the normal input price, and reading it costs a tenth. The prefix lasts five minutes by default, renewed by each use, and writing a one-hour cache costs twice the normal input price.